**The "ready-made legal artifacts" in Anthropic's webinar for legal teams are just fixed demos, aren't they? I assumed I couldn't use my own files.**

They go further than a fixed demo. In Anthropic's webinar "How legal teams can get started with Claude," a ready-made legal artifact means an interactive tool built for one specific task, with playbook review and a citation check given as examples. According to Anthropic, a user opens the artifact and tries the example that comes built into it. After that, the user can add their own documents and share the artifact with colleagues. Anthropic presents these ready-to-use artifacts as a way for a legal team to get started with Claude quickly.